# Troubleshooting: the second federated Admin API command in a CI job fails to authenticate

**Setting.** A GitHub Actions job calls the Claude Admin API through the `ant` CLI. It authenticates with workload identity federation, in which the CLI or SDK trades the job's JWT for an access token. One step writes the JWT to a file once, and the job then runs:

```bash
export ANTHROPIC_FEDERATION_RULE_ID=fdrl_...
export ANTHROPIC_ORGANIZATION_ID=<org-uuid>
export ANTHROPIC_SERVICE_ACCOUNT_ID=svac_...       # optional
export ANTHROPIC_IDENTITY_TOKEN_FILE=/path/to/jwt  # or ANTHROPIC_IDENTITY_TOKEN

ant beta:organization:workspaces list
ant beta:organization:api-keys list
```

**Symptom.** The first command works and the second does not.

**Cause.** GitHub Actions tokens carry a `jti` claim, and by default a JWT with that claim is accepted a single time. Each `ant` command is a new process, so the second one presents a JWT that has already been spent. A long-running SDK client, built with no arguments from the same variables, meets this limit when it refreshes its access token ahead of expiry and the file still holds the old JWT.

**Fixes.**

- For a series of `ant` commands, replace the environment variables with a federation profile, which saves the access token between commands.
- Otherwise, write a new JWT to the identity token file before every new process and before every refresh.

**If the first command fails too.** Check the rule that `ANTHROPIC_FEDERATION_RULE_ID` names. It needs `oauth_scope: org:admin`, and its target service account needs `admin` as its `organization_role`. Should the rule not exist yet, the pipeline can't bootstrap it: this one rule is created by a human in the Claude Console. An interactive `ant auth login` is not the workaround for an automated workload.